**Q: My server's responses are too varied for a static mock. Can a model play the server? Any catches?**

It can. Set `type: agent` in the MCP mock file's frontmatter and write instructions in the body. During `claude plugin eval`, Claude Code has the judge model, the one you can choose with `--judge-model`, answer as the server by following those instructions.

There are two catches. Answers come from a model call, so they vary between runs and change when you switch judges. There's also a cap: all agent mock calls in a run share one budget of four times the case's `max_turns`. With `max_turns` at 10, that's 40 calls in total, and a call beyond the budget aborts the run with score 0. Replaying saved recordings from `mocks/.replay/` makes identical calls repeatable.